# How to Change or Remove an External Key Config in the Claude API

An external key config in the Claude API is addressed by its `external_key_id`. Changing a config and removing it use the same path with different HTTP methods.

**To change a config,** call Update External Key:

```
POST /v1/organizations/external_keys/{external_key_id}
```

The update is partial. Send only the fields that should change, because any field left out of the request keeps its current value.

**To remove a config,** call Delete External Key:

```
DELETE /v1/organizations/external_keys/{external_key_id}
```

**Account for the Workspace Policy.** An organization's Workspace Policy can list an External Key as an allowed key. For as long as the policy lists it, that External Key can't be deleted or reconfigured. The error code for this situation is `external_key_in_workspace_policy`, and its HTTP status is 400.

**Identify the error from its details.** Every External Keys error has a `details` object that contains its `error_code`. For the Workspace Policy error, the object's type is `ExternalKeyInWorkspacePolicyErrorDetails`, and it holds this value:

```json
{ "error_code": "external_key_in_workspace_policy" }
```

Three other details types exist for the remaining External Keys errors: `ExternalKeyChangedErrorDetails`, `ExternalKeyValidationFailedErrorDetails` and `ExternalKeyValidationTimedOutErrorDetails`. Each of them carries the `error_code` of its own error, so a client that receives an External Keys error can check that field to learn whether the Workspace Policy is the cause.